**The HIPAA-ready version of Claude and sensitive client details**

The HIPAA-ready version of Claude is offered on Enterprise plans only, so a nonprofit on the Team plan doesn't have it. Whether an organization has this version decides how staff treat health and disability details: without it, those details are left out of Claude. Immigration status gets the same handling as health details. If protected health information (PHI) is central to the work, the organization should first look at whether HIPAA covers it and at the Business Associate Agreement that Anthropic offers with this configuration.